**A second checklist for `prefix_binding_mismatch`**

`prefix_binding_mismatch` is how the Claude API's `input_transformations` array (beta header `thinking-binding-controls-2026-08-01`) says that what came before a preserved thinking block has changed. The first step is comparing `system`, `tools`, and `messages`. If nothing differs there, three causes remain to check on models such as `claude-opus-5-6`:

- an image or document URL whose content changed
- an MCP server whose tool list changed
- a thinking block that was left out, moved, or put back